**Q: The sample `mcp-proxy` config for Claude Enterprise MCP tunnels allows `10.0.0.0/8`. My servers are in that range, so I figure I can leave it alone. Right?**

It covers your servers, but it is probably much wider than it should be. The `upstream.allowed_ips` setting in `config/mcp-proxy.yaml` is your protection against server-side request forgery (SSRF), an attack that tricks a server into sending requests to unintended destinations. Set it to the narrowest IP ranges that still cover every server you route to.

Suppose your Docker Compose install routes only to servers in `10.0.12.0/24`:

```yaml
routes:
  search: http://10.0.12.7:9000
upstream:
  allowed_ips:
    - 10.0.12.0/24
```

If a routed authorization server sits in a different range, include that range as well.